**Reading a coordinator roster line by line**

Claude Managed Agents (Create Agent, `POST /v1/agents`, beta header `managed-agents-2026-04-01`) supports a `coordinator` topology, in which the session's primary thread spawns session threads that each run an agent from the `agents` roster. Anthropic recommends `multiagent_20261001` instead, but a `coordinator` configuration looks like this:

```json
{
  "multiagent": {
    "type": "coordinator",
    "agents": [
      "<writer-agent-id>",
      {"type": "agent", "id": "<reviewer-agent-id>", "version": 3},
      {"type": "self"},
      {"type": "advisor", "model": "<advisor-model-id>"}
    ]
  }
}
```

The first entry is the short form, a bare agent ID string.

The second is an agent reference. Its `id` runs from 1 to 128 characters. `version` is optional and must be at least 1 when given. Here it selects version 3, and omitting it would select the latest version.

The third, `self`, stands for the agent that owns this configuration. The server resolves it to a concrete agent reference, and it allows the agent to invoke itself recursively. A roster may contain it once at most.

The fourth adds an advisor, a model the primary thread may consult mid-turn. One is permitted per roster, under the roster name `anthropic.advisor`. The `model` must be a Claude model ID that is permitted as an advisor for this agent's model.

The roster as a whole takes 1–20 entries, which must resolve to distinct agents once `self` and strings are expanded. The writer and reviewer must both exist and be unarchived. Neither may have `multiagent` set, since depth is limited to 1.